**Q: After I approve one file going to a connector, will Claude Code ask me again for every file, or in tomorrow's session?**

Not necessarily. With file transfers (beta), the guaranteed prompt covers only the first transfer from your computer to each claude.ai connector other than Google Drive, Gmail and Microsoft 365. Beyond that, your permission mode and permission rules decide, and files can go out with no prompt if they allow it. That includes files sent in later sessions on the same computer.

Uploads to Google Drive, Gmail and Microsoft 365 never get the forced first prompt, so every one of them, including the first, can proceed unprompted when your mode and rules permit.